**Our CI runners only export `AWS_DEFAULT_REGION`, never `AWS_REGION`. Will the SDK clients for Claude Platform on AWS notice it?**

Yes in every SDK except Java. The lookup begins with the region you set on the client: `aws_region` in Python, `awsRegion` in TypeScript and PHP, `AWSRegion` in Go, `.region()` in Java and Rust, and `AwsClientOptions.AwsRegion` in C#.

When that option is absent, the client reads the `AWS_REGION` environment variable. All SDKs other than Java try `AWS_DEFAULT_REGION` next, so your runners are covered there. The TypeScript and Rust SDKs go one step further and check your AWS config file afterward.

Java works differently: it reads the environment only when you call `AwsBackend.fromEnv()`, which uses the default AWS Region provider chain.